**Q: I ran `./start.sh` in the OpenShell quickstart for Claude Managed Agents and it never returned to the prompt. I assume it's meant to stay running?**

Yes, leave it running. In the NVIDIA OpenShell quickstart in `anthropics/claude-quickstarts`, `./start.sh` does three things. It checks the OpenShell gateway, the local service that creates sandboxes. It builds the `shs-openshell` image. Then it starts the poller, `ant beta:worker poll`, which claims sessions from the self-hosted environment's work queue. Healthy output ends with `polling env=env_...`.

Create your first session from a second terminal in the same directory, while the first one keeps polling. The `start.sh` terminal is also where the lines about sandbox creation and tool calls appear once a session is claimed.